**A runbook entry for a delete that ran twice**

A theatre company's script removes old Claude projects and their text documents after each season. It crashed halfway, was rerun, and logged 404 messages that the runbook does not list.

The runbook holds only the wording from read calls. The Claude Compliance API's delete endpoints have their own text, with type `not_found_error`:

```text
DELETE /v1/compliance/apps/projects/{project_id}
No project found with provided id, or it has already been deleted.

DELETE /v1/compliance/apps/projects/documents/{document_id}
No project document found with the provided id, or it has already been deleted.
```

Both mean that the ID does not exist or has been deleted. The project message can also appear for a project that still exists, because the API doesn't return every project in the new projects experience.

The strings are stable enough to copy into a runbook but might be reworded, so the script itself should match on status 404 and `error.type`.